**Auto-compact on Bedrock, Vertex and Foundry**

Auto-compact, Claude Code's automatic compaction, was improved in version 2.1.353 (December 18, 2026) on Bedrock, Vertex and Foundry, and with telemetry off. It no longer started too late with code or non-English text. Messages that the user sent while it was running were read by Claude right after it.